A science lesson plan can still be written when the Learning Commons Knowledge Graph, which gives Claude access to academic standards, is not connected: Claude is told to work from best knowledge and include a disclaimer footer. With the Knowledge Graph connected, the instructions to follow are in the Science section of `references/learning-commons-kg.md`. Both cases are covered under "Standards grounding" in the science reference of Anthropic's `k12-lesson-plan-creation` skill.